A music school's enrollment agent talks to the school's calendar through an MCP (Model Context Protocol) server. The developer pasted the calendar login into the agent's definition, so every change of login means editing the agent.

The MCP connector in Claude Managed Agents keeps those two concerns apart. MCP servers are declared on the agent, while credentials are injected from vaults at the session. A vault is the Managed Agents resource that holds credentials, and it supports create, credential add and rotate, OAuth refresh, and archive.

The developer should leave the calendar server's declaration on the agent, create a vault, add the calendar credential to it, and let the session receive the credential from that vault. A changed login is then handled by rotating the credential in the vault, and a vault the school stops using can be archived.